**`anthropic.ThinkingConfigParamOfAdaptive` won't compile. There's an `OfEnabled` helper, so where is the adaptive one?**

It doesn't exist. The Anthropic Go SDK has `ThinkingConfigParamOfEnabled` for token-budget thinking but no `ThinkingConfigParamOfAdaptive` counterpart. To request adaptive thinking, the mode where Claude decides when and how much to reason, write the union as a struct literal and give it the address of the adaptive variant:

```go
adaptive := anthropic.ThinkingConfigAdaptiveParam{Display: anthropic.ThinkingConfigAdaptiveDisplaySummarized}
params := anthropic.MessageNewParams{
    Model:     "claude-opus-5-6",
    MaxTokens: 16000,
    Thinking:  anthropic.ThinkingConfigParamUnion{OfAdaptive: &adaptive},
    Messages: []anthropic.MessageParam{
        anthropic.NewUserMessage(anthropic.NewTextBlock("How many r's in strawberry?")),
    },
}
```

Note the `&` in `&adaptive`: `OfAdaptive` takes the address of the `ThinkingConfigAdaptiveParam` value. The `Display` field opts in to summarized thinking text, which Claude Opus 5.6 omits by default.